A lab manager at a young biotech company is tired of watching her team jump between one tool for experiment notes, another for data and a third for analysis. She wonders whether AI help could live inside the software that scientists already open every morning.

Benchling is one company that took this approach. It is an R&D platform for biotech, and scientists use it daily to manage data, document experiments, run analysis and collaborate. According to Anthropic's customer case study, Benchling uses Claude in Amazon Bedrock to embed AI agents directly into those scientific workflows. The agents automate tedious tasks for researchers who work with complex biological data. Because Benchling is already part of scientists' daily work, the AI sits where the data is managed and the experiments are recorded.